# Decision Guide: How Cox Communications Steers Employees Among Claude Tools

Eric Pace, Head of AI at Cox Communications, outlined the company's tool guidance in Anthropic's June 25, 2026 Q&A. His remarks map onto four questions an employee might ask.

**1. Which provider for a large language model in the cloud?** Use Anthropic through Amazon Bedrock. This is the default at Cox, and a team departs from it only when it has a specific reason.

**2. Why that default?** Pace said much of what Cox needs in order to adhere to its responsible AI principles comes out of the box with Anthropic, while other options would force the company to "double down" on some of that work. Teams' own comparisons support the choice, he said, and he had never seen anybody report using Claude and then finding another model better.

**3. Claude Code or Cowork?** The test is comfort in an IDE (integrated development environment). An employee who is comfortable there should use Claude Code. One who is not should use Cowork, which gives Claude access to local files so it can complete tasks autonomously and is aimed at non-technical knowledge work.

**4. How much freedom is there?** Cox sets guardrails and lets employees build as they like inside them. Because every call is proxied through the company's gateway, Pace said, Cox can see everything employees are doing.

The two tools are not exclusive. Pace said he uses Claude Code for pretty much everything and has started using Cowork for long-running research tasks; he built a personal-brand engine in Cowork. President Mark Greatrex described a different pattern, using Claude all the time as a thought partner that makes him more creative and productive.